**What are all the ways I can get Claude to review code? I keep seeing different names.**

Five options are worth comparing, and they differ in trigger, location, and eligibility:

- **Code Review**: pull request activity or an `@claude review` comment; Anthropic infrastructure; Team or Enterprise organizations with GitHub repositories.
- **`/code-review`**: you run it on your branch; your Claude Code session; any plan.
- **Ultrareview**: you start it from Claude Code; a cloud sandbox; claude.ai sign-in required.
- **Claude in your own CI** (GitHub Actions or GitLab CI/CD): pipeline events; your CI runners; a Claude API key or cloud provider credentials.
- **Your own reviewer** (a subagent or skill): you or Claude invoke it in a session; wherever you run Claude Code; anyone who writes one.